**Q: Zoom Meeting SDK on Windows. Need filters on participant video. Can `ICustomizedVideoContainer` do it?**

No. `ICustomizedVideoContainer` is the SDK-Rendered approach, where the Zoom SDK draws the pixels and gives you no raw frames. For effects or filters, the Zoom plugin's Meeting SDK (Windows) skill recommends the Self-Rendered approach, which uses `IZoomSDKRenderer` with raw data. The skill gives the same advice if you are building a custom rendering engine or need full pixel control.

With Self-Rendered, decoded frames arrive through `IZoomSDKRendererDelegate::onRawDataFrameReceived(YUVRawDataI420*)`, and you process and draw them yourself with D3D11, OpenGL, GDI or another engine. Expect more code: you must convert YUV420 to RGB/BGRA for display, manage frame buffers and timing, and call `StartRawRecording()` before frames flow.